An outside trademark attorney receives a client's first-pass memo on a smart-home hub name and needs to know what was already checked before commissioning a full search. In memos from `/ip-legal:clearance` (ip-legal plugin, Anthropic's claude-for-legal repository), the Similar marks check answers this. It lists the sources searched with dates and the scope: classes, jurisdictions, exact versus fuzzy matching, and whether a design search was done. It also lists the adjacent families swept, as confirmed with the user; these are word families a competitor might pick when the direct mark is taken, such as HUB / NEST / LINK. A table then gives each mark with its source, classes and goods/services, owner, status, first use and a note on why it matters. Any family not swept is listed explicitly as an input to the full professional search rather than silently skipped.